`bundle_id` is the single required argument of the `anthropic_beta_claude_tag_bundle` data source in the Anthropic Terraform provider. It is a String holding the identifier of a Claude Tag Bundle (a named set of access Claude can use in Slack), and that identifier starts with `capp_`. The data source's read-only `id` attribute holds the same `capp_` identifier.

```hcl
data "anthropic_beta_claude_tag_bundle" "example" {
  bundle_id = "capp_..."
}
```